**Rewriting a tool call while approving it in Claude Code**

A hook can approve a Claude Code tool call and alter its arguments before it runs. The new arguments are not merged with the old ones. They take the place of the whole input object, which means every unchanged parameter has to be copied into them. The rewritten call is also checked again against deny rules and ask rules. This option exists only when a `PermissionRequest` hook answers `"allow"`, and the hook supplies the replacement in the `updatedInput` field of its `decision`.